Model selection is the last lever in Claude API cost optimization. The chosen model constrains the intelligence ceiling of the workload, so it comes after every lever that leaves that ceiling alone, such as prompt caching and batch processing. Without an eval (a test set that scores output quality), swapping models is the riskiest change available. One exception applies: a project that has an eval and is tuning one change at a time against it can explore model and effort together early, since the eval can detect a stronger model at lower effort being the cheaper combination.